Enterprise and API are the account types attached to Anthropic's announcement that organizations can apply to offer certain cyber products on Claude, namely defensive security tools in which customers neither direct the model nor view its raw output. That announcement is filed under Security as its department and under Safeguards as its feature. These labels appear in the Claude changelog on the update about constrained product applications in the Cyber Verification Program (CVP).